The Analytics dashboard in claude.ai, at claude.ai/analytics, shows how people use Claude in a Claude Enterprise organization. A Claude Console organization, which builds with the Claude API, has two pages in the Claude Console that show what it uses and spends. They are the Usage page at platform.claude.com/spending/api-usage and the Cost page at platform.claude.com/spending/cost.